The travel-planning agent at a tour operator has to investigate six cities for a group itinerary. Its developer wants helpers that think exactly as the main agent does, but he worries about helpers spawning helpers without end. In Claude Managed Agents (beta), a multiagent session has a coordinator, the agent that delegates, and a roster, the list of agents it may delegate to. Putting `{"type": "self"}` in that roster lets the coordinator give self-contained sub-tasks to copies of itself and then combine what those copies report.

Every copy has the coordinator's model, system prompt and tools. The one thing missing is the ability to delegate further, so a copy assigned to Lisbon does that research itself. The entry goes in `predefined_agents`, under `subagents`, inside the agent's `multiagent` block: `"subagents": {"type": "enabled", "predefined_agents": [{"type": "self"}]}`.